**I believe the "Schema" in the clinical-trial-protocol skill is a flow diagram done in text. Have I got that right, and what must it show?**

That's right. In Anthropic's clinical-trial-protocol skill (anthropics/healthcare), the Schema, Section 1.2, is a text-based flow diagram of study progression. Its required elements are:

- The screening period, with duration and key activities
- Randomization with the allocation ratio, such as 1:1, if the study is a randomized controlled trial (RCT)
- Each study arm, with its label, target enrollment, intervention details and treatment duration
- Key time points: Baseline, Week 4, Week 12, End of Treatment and Follow-up visits
- The follow-up period, with duration and key assessments
- The study end